Checking a prompt before Claude ever sees it is the job of a feature that Anthropic moved out of beta for organizations on Claude Enterprise. The feature is called inference hooks. According to Anthropic's Claude changelog, where the change was announced as a Security item, the end of the beta applied to the Enterprise account type.